`name` is the read-only string in each entry of the `tools` list under `web_fetch.url_sources.server_tool_results.except` and `.only` in the Anthropic Terraform provider's `anthropic_beta_bedrock_agent` data source, which reads a Managed Agents agent on Amazon Bedrock. It holds the name of the tool. The value is compared exactly, so upper and lower case letters are different.

```text
tools.agent_toolset_20260401.configs.web_fetch.url_sources.server_tool_results.except.tools
  name  (String)
tools.agent_toolset_20260401.configs.web_fetch.url_sources.server_tool_results.only.tools
  name  (String)
```